A logistics company's finance lead asks where the billing setup for the new shipment-summary bot lives, and the developer can't say whether it belongs to the model or to something above it. Claude in Microsoft Foundry answers this with a two-level hierarchy. The upper level is the **resource**, which holds security and billing configuration. The lower level is the **deployment**, a model instance that the application calls through the API.

Order matters during setup: the Foundry resource comes first, and one or more Claude deployments are then created inside it. For the shipment bot, the developer creates a resource in the Foundry portal, deploys a Claude model within that resource, and sends requests to the deployment. Questions about billing or security configuration point to the resource, while the bot's API calls target a deployment.